One user message carries everything that Claude needs to write an answer at Level 3 (summary indexing and re-ranking) of the July 2024 Claude Cookbook guide to retrieval augmented generation. The question, the re-ranked documents and the answering instructions are joined in a string called `prompt`. The reply is capped at 2500 tokens, and the model in the code is `claude-haiku-5-5`. In Python, these settings are the arguments to `client.messages.create`:

```python
client.messages.create(model="claude-haiku-5-5", max_tokens=2500, messages=[{"role": "user", "content": prompt}])
```